Labeling a turn as "cancelled" or "finished" requires state kept in the client, such as a flag set when it sends `user.interrupt`. Claude Managed Agents (beta) offers no interruption-specific stop reason to read. Both an interrupted turn and one that completes by itself end with the identical value, `stop_reason: end_turn`, so a loop that drains the event stream must consult its own flag to tell them apart.